After reading twenty pages of industry data, an investment committee member asks what any of it means for where money might go. The fifth step of the `sector-overview` skill in Anthropic's anthropics/financial-services repository, Investment Implications, takes up that question in four parts. It asks where the best risk/reward opportunities are. It asks what thematic bets can be expressed through the sector. It sets out the key debates as bull versus bear arguments, meaning the optimistic case against the pessimistic one. Finally, it lists catalysts that could change the sector narrative. The repository states that its agents draft analyst work product and do not make investment recommendations, with every output staged for human sign-off, so this part of the report is material for the committee's own judgment.